An empty cell in a trade study matrix should be reported as a finding. It should not be counted as zero, and it should not be filled with a guessed score. Spotting such gaps goes with a second check, that the weights across all criteria add up to 100. Both validations happen in Step 1, "Load the matrix," of trade-study-report, the skill in the Claude for Manufacturing plugin that writes scored comparisons and decision memos.